**Q: Zoom Phone call logs and AI call summaries for one user. Is `phone:read` enough?**

Yes, going by the Classic OAuth Scopes reference in the Zoom plugin of Anthropic's knowledge-work-plugins repository. The classic OAuth scope `phone:read` ("View your phone information") is associated with seven call data APIs: Get user's call logs, Sync user's call logs, Sync user's call history, Get call history detail, Get call log details, Get call element and Get User AI Call Summary Detail. Watch one similar name: Get user's call history is listed under `phone:read:admin` but not under `phone:read`, which has the Sync version instead.